To make a demand letter follow a document that counsel has already supplied, with the same structure, tone, signature block, privilege markings and usual order of sections, the litigation-legal plugin in Anthropic's claude-for-legal repository relies on seed docs. These are listed by demand type in a table under Demand-letter practice in `~/.claude/plugins/config/claude-for-legal/litigation-legal/CLAUDE.md`. Consulting that table for the intake's demand type is the first step of template selection in the plugin's `/demand-draft` skill, and any seed doc found there becomes the template Claude is instructed to match.